**Review: a certificate plan for a Claude Enterprise MCP tunnel**

A colleague proposed the plan below for an MCP tunnel in Claude Enterprise with three routes, each with its own hostname. The team will supply its own certificate authority (CA) and issue the server certificate itself.

```text
CA:               a publicly trusted root
CA upload:        one PEM file with two certificates
BasicConstraints: CA:TRUE, not critical
KeyUsage:         keyCertSign
Server files:     tls.crt only
Server SAN:       DNS names for two of the three routes
```

**CA.** Anthropic refuses publicly trusted roots. Replace this with a private, self-signed root.

**CA upload.** The file may contain only one certificate. PEM is the right encoding. Remove the second certificate and keep the size at or under 8 kB.

**CA extensions.** `CA:TRUE` is the correct value, but `BasicConstraints` must also be marked critical. The `KeyUsage` line is fine, since it includes `keyCertSign`. The plan never mentions `SubjectKeyIdentifier`, which the CA certificate must have, so add it.

**Server files.** Because the team issues the server certificate, the server certificate requirements apply. They call for a pair of PEM-encoded files, `tls.crt` and `tls.key`. The key file is missing from the plan.

**Server SAN.** The Subject Alternative Name (SAN) leaves one route uncovered. There are two valid fixes. One is to add a DNS name for the third route's hostname, so that every route is listed. The other is to use the wildcard `*.<your-tunnel-domain>`, a single entry that covers all routes.